`connector` and `all_connectors` are resource kinds in the `anthropic_beta_rbac_role_permissions` data source, which lists a role's permissions in the public beta Anthropic Terraform provider. Grants on either kind can carry three types of `action`. One is a tool-access action (`use` or `always_allow`), another is the scope action (`grant`), and the third is an authentication-method action (`interactive` or `managed`).